**Is there a dry run for Inference hooks? I want to see what my policy would block before it annoys real users.**

Yes, it's called shadow mode. In Claude Enterprise Inference hooks, shadow mode runs your hook on live traffic so that you can observe its verdicts. Your AI security server is sent whatever you chose to check and answers allow or deny just as it would under enforcement. The difference is that a deny has no blocking effect: the request continues to the model, and it also continues if your server can't be reached.

Use it to tune your policy on your organization's actual traffic before enforcing. One exception applies with **Check files** (beta) on, where a few files are still refused even in shadow mode.